A sandboxed Claude Code command on Linux or WSL2 that needs a Unix socket can't be granted just one path. Its `socket(AF_UNIX, ...)` calls are stopped by a seccomp filter that has no way to see paths, so the per-path `allowUnixSockets` list does nothing there. The key to use opens all Unix sockets at once, including Docker's, which can yield control of the host. It is `sandbox.network.allowAllUnixSockets`:

```json
{"sandbox": {"network": {"allowAllUnixSockets": true}}}
```